A contractor has inherited an Android app with Zoom meetings built in and must track down a class she has only seen mentioned in old code. The captured Zoom Meeting SDK Android API reference runs to `1003` pages, and she wants a starting point. The Android Reference Map in the Zoom plugin, a partner-built Claude plugin in Anthropic's knowledge-work-plugins repository, lists the key API entry pages:

```
index.md
annotated.md
classes.md
files.md
hierarchy.md
functions.md and functions_*
functions_func_*
functions_vars_*
```

Six of these are single named files: `index.md`, `annotated.md`, `classes.md`, `files.md`, `hierarchy.md` and `functions.md`. The names ending in `*` are patterns that each cover a group of pages. For her class she begins with `classes.md`, and she keeps the rest of the list at hand for later lookups in the same reference.